**Q: Is there a quick test for whether our data retention exemption is live? And does an error prove that we don't have it?**

After finishing setup from an approved Enterprise Frontier Safeguards (beta) application, send one request to a supported Covered Model, meaning a model that requires data retention. Send it from a workspace under Legacy zero data retention (Legacy ZDR) in an internal use organization. Success means that the exemption is in place. Without the exemption, you get a data retention error.

An error alone isn't proof, though. A model outside the exemption's support produces the same failure, so confirm that the model is supported before drawing a conclusion. This test applies on Claude Platform, Claude Platform on AWS, and Claude Models on Google Cloud (Anthropic managed).